Three routes exist for handing a contract to Claude for an IP clause review under Anthropic's ip-legal plugin: point to a local file, share a Google Drive link, or paste the text itself. The argument hint reads `"[file path | Drive link | paste text]"`. A user who supplies none of these is asked for the agreement, as the skill's instructions direct. The command that accepts these inputs is `/ip-legal:ip-clause-review`, shown here with a file:

```
/ip-legal:ip-clause-review ~/Documents/vendor-sow.pdf
```